Scholar Sidekick, a citation plugin listed in the Claude marketplace, attaches a provenance metadata block to each formatted response. Provenance here means a record of how the citation was produced. The block has four fields: `formatter`, `styleUsed`, `requestId` and `warnings`. With it, users can see exactly which engine produced each citation.